The Rapid7 Bulk Export plugin in the Claude marketplace provides eight tools for its work of exporting and analyzing Rapid7 InsightVM vulnerability data via SQL queries. In the order that its listing gives them, the tool names are:

```
start_rapid7_export
check_rapid7_export_status
download_rapid7_export
load_rapid7_parquet
query_rapid7
get_rapid7_schema
get_rapid7_stats
list_rapid7_exports
```

Every one of the eight names contains the string `rapid7`.